Thousands of requests built from one template all inherit any flaw in that template. Before handing them to Claude's Message Batches API for asynchronous processing, send a single example through the Messages API and confirm it validates. If the dataset is very large, breaking it into several smaller batches can also make the job easier to manage. The first habit is known as a dry run of the request shape.